# Announcement to members: Claude requests will pass a policy check

**To:** everyone who uses Claude in our Claude Enterprise organization

We are introducing Inference hooks, an Anthropic feature for enforcing policy inline. When you submit a governed prompt, it goes to our AI security server, which answers allow or deny before Claude acts. That server is an HTTPS service; an organization can run it itself or have a security vendor run it, and developers build its evaluation logic. The same mechanism can check Claude's tool calls when **Validate tool calls** is on and, in beta, the details of some uploaded files.

**What you will notice first.** Nothing. We begin in shadow mode, in which verdicts on live traffic are observed and not acted on.

**What comes next.** We will set a rollout percentage, so that only a chosen fraction of requests is inspected, and raise it over time.

**Exemptions.** The feature supports exclusions, within limits. A member is exempt only when set to **Custom roles** and assigned a role chosen for exclusion. Both conditions must hold.

**When a request is denied.** After enforcement begins, three things are true of a denied request:

1. The model never receives it.
2. The denial is written to the organization's Activity Feed.
3. The message is not wiped. The Claude product you are using keeps it under that product's own data retention rules. On claude.ai, for instance, the blocked message stays in your conversation.

Send questions about the schedule to your administrators.